**Creating, reading, updating and deleting Zoom Phone call queues**

A new call queue in Zoom Phone is created by POST `/phone/call_queues` (`createCallQueue`), and existing queues are listed by GET on the same path (`listCallQueues`). One queue is addressed at `/phone/call_queues/{callQueueId}`, which accepts GET for details (`getACallQueue`), PATCH for updates (`updateCallQueue`) and DELETE for removal (`deleteACallQueue`). They are five of the 17 operations that the Zoom plugin's Phone API reference, in Anthropic's knowledge-work-plugins repository, tags as Call Queues.